**I've spent months setting up skills and connectors in Claude. Do I have to rebuild all that for Claude Duet, and does it have its own usage allowance?**

You don't need to rebuild anything. Claude Duet runs on your Claude account, so the memory, skills, and connectors you've already set up in Claude are there from the first message you send. Your Claude account settings carry over too. As for usage, Claude Duet uses the usage limits of your existing plan. It's a research preview, available through a waitlist on Pro, Max, and Ultra plans in the US, India, Indonesia, Brazil, and Japan, and you sign in to the app with your Claude account.